**An onboarding conversation about Claude Managed Agents environments**

*New engineer:* I'm about to create my first session. Is picking an agent enough?

*Mentor:* Session creation also requires an `environment_id`. An environment is a configuration template, and containers are spun up from it in Anthropic's infrastructure.

*New engineer:* So I write a fresh one for every session?

*Mentor:* No, it's reusable. We keep one per use case. The data visualization jobs share an environment with their package set, and the web development jobs share another with different packages.

*New engineer:* Who adds capacity when many jobs arrive, and who manages the containers over their lifetime?

*Mentor:* Anthropic does. Scaling, container lifecycle and work orchestration are on their side for these containers.

*New engineer:* My agent installs packages, uses our MCP servers and calls one API. What network settings do I need?

*Mentor:* Use the deny-by-default policy and opt in to those three things. In the TypeScript SDK, which adds `managed-agents-2026-04-01` automatically, it looks like this:

```ts
const env = await client.beta.environments.create({
  name: "my_env",
  config: {
    type: "cloud",
    networking: {
      type: "limited",
      allow_package_managers: true,
      allow_mcp_servers: true,
      allowed_hosts: ["api.example.com"],
    },
  },
});
```

*New engineer:* The first flag is for registries such as PyPI and npm, the second is for the agent's configured MCP endpoints, and the list is for the API?

*Mentor:* Correct, with one side effect. Under `limited` networking, `allowed_hosts` is also what `web_search` and `web_fetch` are checked against, so `api.example.com` is reachable by those tools as well. If your job doesn't need the web, turn both tools off.